**Running the neutrality tests yourself**

Anyone who wants to check how evenly Claude handles opposing political views can run the same tests that its developer runs and send back feedback. According to Anthropic's own testing, its models keep a high level of neutrality, and that result is open to outside checking because Anthropic has publicly released the dataset behind its political bias evaluation.